A home gardener has been keeping her seed-starting schedule in a spreadsheet that she dreads opening. She knows what she would prefer: something she can tap through, with each plant on its own card and a calm, earthy look. She cannot code and doesn't want to learn for one hobby project.

Claude suits this job because it can build custom interactive tools, including trackers, organizers and goal systems, right inside a conversation. Her message should cover two things: what she wants to track, organize or build, and how the result should look and feel. She might write, "Build me a planting tracker with a card for each vegetable, in soft greens, that feels relaxing to browse." Claude then designs an app with the features and the feel she described.